**Our Java service stores the ID of a Claude Managed Agents environment (`env_...`). Can it fetch just that one, or does it have to pull them all and filter?**

It can fetch the one it needs. The Anthropic Java SDK exposes the beta Managed Agents environments under `client.beta().environments()`, and there are two separate read calls. `retrieve` takes an environment ID and returns that single environment, while `list` takes no ID and returns your environments:

```java
// One environment, by ID
var env = client.beta().environments().retrieve(environment.id());

// The list of environments
var environments = client.beta().environments().list();
```

Here `environment` is the object returned when the environment was created, and `environment.id()` is the ID you stored. Reach for `list()` when you don't yet know which ID you want.